A finance operations expert disagrees with how an agent closed a case, and the engineer beside her can't say why it chose that answer. Anthropic's article "Don't let infrastructure slow down your agent build" says such failures can't be explained, and so can't be fixed, without an observability platform. Every run produces a transcript: each tool call, what came back, and what the agent decided next. The platform provides a schema for processing transcripts, and each one can be written to durable, searchable storage with the test case or real-data ID and the versions of everything that produced it. When results disagree, someone opens the transcript and debugs the agent. Experts also review the agent's work there, because engineers can't judge whether an exception was resolved correctly and experts won't read raw JSON.